The connector authentication moment is a planned step in an organization's Claude rollout in which users authenticate their connectors, the links that give Claude access to tools such as Slack and Google Drive. It matters because Claude can't reach the tools and data that a user's work depends on until this is done. Anthropic advises against leaving the step to chance and suggests two ways to run it: a 10-minute calendar hold on launch day, or a rotation of teammates available to help with setup.